Line-level code completion was as far as existing AI coding tools went for Smartsheet's engineers before Claude Code, and their data was split among Snowflake, service databases and internal APIs. One executive's view was that fixing this requires cultural change: a team first becomes comfortable having the tool write code, then teaches it the team's patterns so gains are shared, not just individual. He held that AI adoption is a knowledge problem that most companies mistake for a tools problem. That executive was Drew Garner, SVP of AI & Data Platform at Smartsheet.